An analyst at a logistics firm sends Claude a crowded freight chart through the Claude API and asks for the value in a tiny label. The answer is wrong, so she rewrites the prompt several times, telling it to look carefully. Nothing changes.

The prompt is not the cause. Claude sees an image once, at a fixed effective resolution. When a chart label or a pair of closely spaced lines is too small at that resolution, no amount of prompting recovers it, and Claude cannot lean in on its own.

What she needs is a zoom tool, which the Claude Cookbook builds in a Python notebook that uses claude-fable-5. Claude asks for a closer look at a region, and her code crops that region from the full-resolution original and returns it magnified. The small label then becomes legible.